# Kickoff memo: what the second site keeps and what it prepares

To the engineers deploying another install of our existing Claude Enterprise MCP tunnel on Docker Compose. We use the "Your own server certificate" option, in which the certificate authority (CA) key stays out of the deployment.

**Keep the routes.** A route is a name paired with a server's internal URL. Your proxy and tunnel client configs must define the same routes as the current install. One of them leads to our OAuth authorization server. It is there because OAuth sign-in through a tunnel requires such a route when that server is inside the network, or when its source-IP allowlist blocks Anthropic.

**Keep the CA.** The CA that we made for this option is active on the tunnel, so take its `ca.crt` and skip creating and adding a CA. The tunnel has two places for CAs, and a new one would fill a place. Under the "Your own CA" option, reuse has a further condition: setup must not have refused the CA.

**Clear any setup token first.** Ask an Owner whether the tunnel has one. If so, it gets revoked and the tunnel's CAs get checked before any certificate work starts. This applies to both options that use our own certificates.

**Issue the certificate.** `tls.crt` and `tls.key` come directly from our self-signed root CA. Put either the wildcard `*.<your-tunnel-domain>` or every route's hostname on the certificate.

**Use that CA for nothing else.** If a connect token holder could obtain a certificate for the tunnel domain from it, that person could pose as our proxy.